Users of Claude Cowork remain stuck at Level 0, the chat stage of Anthropic's adoption levels, unless the tool is linked to their organization's systems. Those links are what enable Level 1. They also raise the value of pre-built plugins, which do much more with real data and organizational context; a sales plugin able to read a critical Salesforce dashboard is the case Anthropic cites. For these reasons, "Deploying Claude across your organization" advises connecting systems and data sources early in the process.